A consultant is working on a client's machine where she cannot install another command-line tool, and the client has no federated identity set up for automated jobs. She still has to apply the client's Terraform configuration for its Anthropic organization.

The Anthropic Terraform provider has a fallback for this. Its README lists a workload identity federation profile with the `org:admin` scope for pipelines, and a login with the `ant` CLI for terminals. For everyone else it says: "If you can use neither, set `ANTHROPIC_API_KEY` to an Admin API key."

She therefore sets the `ANTHROPIC_API_KEY` environment variable, using a key that is specifically an Admin API key, and runs `terraform init` and `terraform apply`. For any other kind of credential, the README points to the documentation titled "Authenticate the Terraform provider".